A 30/60/90-day forecast with confidence bands and named risks follows the month-end close in Anthropic's small-business plugin. It draws on what the reconciled month actually showed for accounts receivable collection timing, fixed costs as coded, and settlement lag. Since the forecast is read-only, this step carries no approval gate itself. The work is done by cash-flow-snapshot, running as Step 2 of the close-month skill.